**Q: Zoom Video SDK, web: how do I make the big video follow whoever's talking?**

Listen for the `active-speaker` event on the client. The custom video guide in the partner-built Zoom plugin for Claude, from Anthropic's knowledge-work-plugins repository, wires it up this way:

```javascript
client.on('active-speaker', (payload) => {
  if (payload.userId) {
    speakerView.setActiveSpeaker(payload.userId);
  }
});
```

Here `client` is the Zoom Video SDK client that has joined the session, and `speakerView` is an instance of the guide's `SpeakerView` class, whose `setActiveSpeaker` method renders the chosen user in the main video and refreshes the thumbnail strip. The handler checks that `payload.userId` is present before passing it on, so an event without a user ID leaves the main video unchanged.